The `oauth2` crate handles token fetching in the gateway example for the Anthropic Rust SDK (beta), and `cargo add anyhow oauth2` installs what that example needs. `TokenUrl` holds the token endpoint, and `BasicClient` holds the client ID and secret for a client-credentials exchange:

```rust
let token_url = TokenUrl::new("https://auth.example.com/oauth/token".into())?;
let oauth = BasicClient::new(ClientId::new("my-client-id".into()))
    .set_client_secret(ClientSecret::new("my-client-secret".into()))
    .set_token_uri(token_url);
let http = reqwest::Client::builder()
    .redirect(redirect::Policy::none())
    .build()?;
```

The token request travels through `http`, which has redirects turned off so that the client secret is not sent on to another address.